**Choosing resolution, format and file names for page images**

Three choices shape the images produced from a PDF: how sharp they are, which format they use and what they are called. Resolution is given with `-r`, so `-r 150` means 150 DPI, and the number can be changed to trade quality for size. Format is either `-jpeg` or `-png`. File names start with whatever prefix comes last on the command line, such as `page`.

```bash
pdftoppm -jpeg -r 150 document.pdf page
```

These are options of `pdftoppm`, as explained in the DOCX skill that Anthropic's article "How to create Skills" (November 19, 2025) offers as an example of instructions for Claude.